Harmless Word or PDF uploads being refused now and then can trace back to how a label rule in Claude Enterprise Inference hooks treats missing reads. Anthropic can skip a Microsoft Purview label read, a read can run slowly or fail, and reads, being part of the beta, can be paused. If the AI security server denies in those cases, innocent files are blocked at times. Switching the rule to allow means labeled files pass on every skipped or failed read and throughout a pause. The file frame signals these cases with `not_checked` in `sensitivity_labels.type`.